**Telling a planned background job from one that ran too long**

A data engineer named Amara runs an import agent built on the TypeScript Agent SDK. Some shell commands are started in the background on purpose. Others are slow and end up there only after running out of time. She wants an alert for the second kind, and she has been timing every command with her own stopwatch code.

Two fields on `BashOutput`, the `Bash` tool's result, replace the stopwatch. `backgroundTaskId` is present for background commands. `timedOutAfterMs` holds the timeout in milliseconds and is set when the command reached its timeout and moved to the background, rather than starting there explicitly. `timedOutAfterMs` requires Claude Code v2.1.210 or later, so on an older version its absence proves nothing.

```typescript
import type { BashOutput } from "@anthropic-ai/claude-agent-sdk/sdk-tools";

function alertIfSlow(out: BashOutput) {
  if (out.timedOutAfterMs !== undefined) {
    console.warn(`Task ${out.backgroundTaskId} hit its ${out.timedOutAfterMs} ms timeout`);
  }
}
```